# Worked example: checking a plugin marketplace's sync status

An administrator at a Claude Enterprise organization wants to see the current record for a plugin marketplace named `engineering-tools`. The Plugins API of the Claude API serves this through Get Plugin Marketplace, `GET /v1/organizations/plugin_marketplaces/{marketplace_id}`, which takes a marketplace ID and returns one `PluginMarketplace` object. The Plugins API is offered to Claude Enterprise organizations only, and not to Claude Platform (Claude Console) organizations or organizations with HIPAA readiness enabled.

The administrator holds an Admin API key with the `read:plugins` scope in `ANTHROPIC_API_KEY` and the marketplace ID in `MARKETPLACE_ID`, and runs:

```bash
curl https://api.anthropic.com/v1/organizations/plugin_marketplaces/$MARKETPLACE_ID \
    -H 'anthropic-version: 2026-10-21' \
    -H "Authorization: Bearer $ANTHROPIC_API_KEY"
```

An example 200 response reads:

```json
{
  "id": "marketplace_01HxQ3v9KpZ2mTn8RwLc4Ys7",
  "created_at": "2026-03-14T09:26:53.589793Z",
  "default_installation_preference": "auto_install",
  "last_sync_ended_at": "2026-03-14T09:26:53.589793Z",
  "last_sync_read_sha": "9fceb02d0ae598e95dc970b74767f19372d61af8",
  "name": "engineering-tools",
  "owner": {
    "type": "organization"
  },
  "source": "directory",
  "sync_status": "success",
  "type": "plugin_marketplace"
}
```

Three fields have names that refer to syncing. Here `sync_status` is `"success"`, `last_sync_ended_at` holds a timestamp, and `last_sync_read_sha` holds `9fceb02d0ae598e95dc970b74767f19372d61af8`.

The `id`, `name` and `created_at` fields show which marketplace was returned and when it was created. The object's `type` is `"plugin_marketplace"`, while the nested `owner` object has a `type` of `"organization"`. The remaining two fields are `source`, set to `"directory"` in this response, and `default_installation_preference`, set to `"auto_install"`.